`call_id`, `call_history_uuid`, `call_element_id` and the recording ID are the correlation IDs named in "Forum-Derived Top Questions (Phone)", a reference in the phone skill of the partner-built Zoom plugin for Claude. The reference places them in its list of routing questions: when someone reports trouble with a Zoom Phone integration, ask at the start which of these identifiers they have available. The plugin is in the anthropics/knowledge-work-plugins GitHub repository.